A game studio is writing internal notes for its leaderboard bot. Claude Sonnet 5.6 writes a script that fetches scores from every region and returns the top ten. Because the raw scores never enter the context window, a developer drafts a note saying that nothing from a run is kept.

The note is wrong. The bot uses programmatic tool calling through the Messages API, meaning Claude calls tools from code in a code execution container. The feature is built on code execution infrastructure and uses the same sandbox containers. Container data, including execution artifacts and outputs, is retained for up to 30 days.

For that reason, programmatic tool calling is not eligible for zero data retention. The corrected note says that filtering keeps scores out of the model's context, while container data can be retained for up to 30 days.